**coworkEgressAllowedHosts**

`coworkEgressAllowedHosts` lists the hosts that web fetch can reach in Cowork and Chat when Claude Desktop runs on 3P, meaning a third-party inference provider such as Amazon Bedrock, Google Cloud's Agent Platform, or Microsoft Foundry. In those two parts of the app, fetch is limited to the listed hosts. Code is the exception: there the list doesn't block fetches to other hosts.